**MCP servers behind a tunnel with several installs: session requirement**

An MCP server reached through a Claude Enterprise MCP tunnel has one added duty when the tunnel runs on several clusters or hosts. It must accept a request for a session that started through another install of the tunnel stack. The request that opens a session and the requests that follow may arrive at different installs, because any connected tunnel client can receive a request. This applies to each MCP server behind the tunnel.